Imagine planning to refine a tool used by a Claude API agent, then switching that tool off and getting nearly the same eval score. The eval is evidently measuring something other than the tool. A sound setup loses points with the tool off, and its transcripts show the tool in use once it is back on. The same off-and-on test applies to memory stores and instruction files, and it establishes whether the mechanism is wired into the eval.